# Design note: network reach of agent tools in third-party Claude Desktop deployments

On third-party (3P) deployments of Claude Desktop, `coworkEgressAllowedHosts` is the list of hosts that the agent's tools may reach. Two releases in October 2026 changed what goes into that list and what uses it.

**Hosts stopped being added automatically.** Before v2.37337.1 (2026-10-13), the app added the hosts of the inference provider, the gateway, and the OTLP collector, plus `api.anthropic.com`, on the administrator's behalf. That release ended the practice. An administrator lists those hosts when agents' shell commands, web fetches, or http hooks call them.

**An empty list became an explicit choice.** The same release gave the Setup window a "Not set" or "Allow none" choice for an empty `coworkEgressAllowedHosts` list, and for an empty `sshHostAllowlist` (beta). Picking "Allow none" saves and exports an empty list.

**Chat joined the list's users.** Chat's file-analysis sandbox, governed by `chatAdvancedFileAnalysisEnabled`, had no network access by default until v2.42304.0 (2026-10-15). From that release it could reach the listed hosts, for example to install packages. Its commands run without an approval prompt, as they do in Cowork, so each listed host is reachable from Chat without one. A missing or empty list still leaves the sandbox offline.

**Tools can also be turned off by name.** `disabledBuiltinTools` takes tool names, and spelling matters. Version 2.37337.1 added a configuration warning for entries written with underscores or hyphens: `web_fetch` draws a warning that gives the correct name, `WebFetch`. It also made a `WebFetch` or bare `Bash` entry added by device management apply to Cowork and Chat conversations that were already open.